"Request didn't fall back" is one of the troubleshooting cases for server-side fallback, the Claude API beta that retries refusals on another model. The first two checks are whether the request included `fallbacks` and whether the refusal came from a safety classifier, because both are required. Sending the `server-side-fallback-2026-07-01` beta without the field has no effect. A minimal opt-in under that beta is:

```json
"fallbacks": "default"
```

Even then the refusal stands if its category is excluded or has no recommended model.